**Questions and answers: Claude in Chrome alongside other Claude products**

*Can I reopen a side panel conversation on another device?*
Yes, where the Claude in Chrome side panel runs as a Claude Cowork session. That is the case on Pro, Max, Ultra, and Team plans, and on Enterprise plans where an admin has enabled it. Conversations are saved to your history and open again on your other devices, and the interface matches Cowork on the web and desktop.

*Does browser work have a separate allowance?*
No. Usage limits span interfaces, so activity in Claude in Chrome counts against the plan limits that also cover Claude and Claude Code.

*Why does my limit fall faster in the browser?*
A browser interaction takes more compute than a regular chat with Claude, so expect the extension to consume more of the limit. Long-running workflows let tasks continue for extended periods, which may use more of your allocation.

*The extension isn't connecting to Claude Code. What comes first?*
Restart or update the Chrome extension. Claude Code should be restarted or updated as well if the extension won't connect to it.

*Is the first step different for Claude Desktop?*
It is the same: restart or update the extension in Chrome.

*The Claude in Chrome toggle in Claude Desktop's Connector settings isn't active. What fixes that?*
An inactive toggle calls for action on the desktop app. Restart Claude Desktop or update it.